Three threats each have a matching defense when Claude Platform calls private Model Context Protocol (MCP) servers:

| Threat | Defense |
| --- | --- |
| The transport provider or a network intermediary inspects payloads | Inner TLS, from Anthropic's back end to your proxy |
| An unauthorized client reaches the tunnel | Outer mTLS (mutual TLS) between Anthropic and the transport provider, plus IP validation |
| Authenticated tunnel traffic uses MCP tools without authorization | OAuth on every MCP server |

These independent defenses are the security layers of MCP tunnels, a research preview.